What Claude can view or modify on the Padlet visual board platform is bounded by the signed-in user's own access: anything that user could not see or change in Padlet itself is out of reach. The reason is that all actions run against the authenticated user's account and follow Padlet's permission model. This is how the Claude marketplace listing describes the access of the Padlet connector.